**Where Managed Agents credentials are stored**

Agents in the Claude API's Managed Agents beta can use credentials while a session runs, and the resource that holds those credentials is called a vault. A developer who wants to keep credentials for agents to use in sessions creates a vault through the Create a Vault endpoint, `POST /v1/vaults`. In API responses, the vault appears as an object named `BetaManagedAgentsVault`.